`update_host` and `playlists` are the final segments of two endpoints in the Conversations tag of the Zoom Revenue Accelerator API, as recorded in the Zoom plugin's `revenue-accelerator.md` reference:

```
PATCH /zra/conversations/{conversationId}/update_host
GET   /zra/users/{userId}/conversations/playlists
```

The PATCH request updates the host ID of a conversation. The GET request, which has the operation ID `getUserPlaylists`, gets a user's playlist.